**Web search ran, but my dispatcher never fired. Did I miss a step?**

*My Claude API agent has a handler that executes each tool and posts the output back. After I added web search, answers started including search findings without my handler doing anything.*

Nothing is missing. Web search is a server tool: Claude runs it internally and works the results straight into its response, with no further interaction from you or your user. Your dispatcher exists for client tools, where your code runs whatever a `tool_use` block names and answers with a `tool_result` block.

One case still needs care. A response can pair a client `tool_use` block with a `server_tool_use` block that has no result yet, and that server result arrives in a later response.